`mcp_oauth` is the vault credential type in Claude Managed Agents (beta) for MCP servers that use OAuth 2.0. Supplying a `refresh` block lets Anthropic refresh the access token on your behalf once it expires. Within that block, `refresh.token_endpoint_auth.type` states how the refresh call authenticates:

- `none`: the client is public.
- `client_secret_basic`: the client secret is used with HTTP Basic authentication.
- `client_secret_post`: the client secret goes in the POST body.